**The Trainual Plugin for Claude: An Overview**

Trainual is a plugin listed on the Claude marketplace. It connects Trainual to Claude so that users can search the training, operations, and performance data that their company keeps in Trainual. The listing summarizes its purpose in one line: "Search your training, operations, and performance data."

According to that listing, connecting Trainual to Claude produces "answers grounded in how your company actually works." The claim covers three named areas: Training, Operations, and Performance.

The listing describes what users can do in three groups:

1. Search processes, policies, and role responsibilities, and see who has completed their training.
2. Pull goals, scorecards, meetings, and team updates.
3. Look up feedback, review cycles, and growth areas.

Each activity is described with a verb of retrieval: search, see, pull, or look up. A question about a documented company process belongs to the first group, a question about a team's scorecard belongs to the second, and a question about a review cycle belongs to the third.

One condition governs all three groups. The listing states, "Access follows your Trainual permissions." The searches and lookups that a person makes through Claude therefore stay within what that person's Trainual permissions allow, whether the subject is a policy, a training completion record, a meeting, or feedback.